Metaprompt is the name of a Claude Cookbook recipe that generates a first draft prompt for developers who have none. It takes the form of a prompt generator notebook, `misc/metaprompt.ipynb` in the `anthropics/claude-cookbooks` repository, and Anthropic links to it through Google Colab at https://colab.research.google.com/github/anthropics/claude-cookbooks/blob/main/misc/metaprompt.ipynb. The result fills one of the three prerequisites of Anthropic's prompt engineering guide: a first draft prompt to improve. The other two are defined success criteria and ways to test against them empirically.